Before her TypeScript agent runs a shell command, a platform engineer's code asks an internal policy service for a verdict. The service is sometimes slow, and she has been wrapping the call in a hand-written timer.

The Claude Agent SDK has a setting for this on the hook matcher, the entry that pairs a filter pattern with the callbacks to run on an agent event. A matcher has one required option, `hooks` (`HookCallback[]`), the callbacks to execute when the pattern matches. The options `matcher`, `timeout` and `onFailure` are optional. `timeout` is a number in seconds:

```typescript
const options: Options = {
  hooks: {
    PreToolUse: [{ matcher: "Bash", hooks: [checkPolicy], timeout: 10 }]
  }
};
```

Here `checkPolicy` is her own callback, and it gets ten seconds. If she omits `timeout`, Claude Code applies the event's default timeout, and SDK callbacks follow the `command` hook defaults.